A truncated response in the middle of a tool-using run can be recovered while the Claude SDK tool runner (beta) is in charge: give the turn a higher `max_tokens` and run it again, since the runner permits retries and parameter changes turn by turn. An agent may also need a ceiling on the loop as a whole, so that the cycle of API calls and tool executions has an upper bound. The setting for that ceiling is `max_iterations`.